Setup is the job of `web-analytics-get-started`, and reporting across sources belongs to `web-analytics-insights`. Three Google services have their own skills in `google-analytics-4`, `google-business-profile` and `google-search-console`, while `product-analytics` and `seo-tools` read data from further analytics and SEO tools. Together these make seven skills, all of which ship in the Claude marketplace plugin Windsor.ai for Web Analytics.